**Archiving idle cloud sessions in Claude Code on the web**

Archiving an idle cloud session in Claude Code on the web changed with the 2.1.340 release on December 8, 2026. It began to usually skip the confirmation when background tasks are running. The warning attached to this change is that archiving can stop those background tasks, and the confirmation is usually no longer there to catch it.